**Giving early pages a longer cache life than the last page**

A server author with a stable paginated list may want clients to hold the opening pages for a long time while checking the last page more often. The Model Context Protocol (MCP), specification version 2026-07-28, allows this. Pages do not have to share a single lifetime, so the server can attach a large number of milliseconds to early pages and a smaller number to the final one. That number goes in each page's `ttlMs` field. The `cacheScope` field has no such freedom and must stay the same across all pages of the request.